Values like `C0456EFGH` and `T0123ABCD` are the documented examples of Slack's own identifiers in Anthropic's Terraform resource for Claude Tag channels, `anthropic_beta_claude_tag_slack_channel`. The first kind identifies a channel and opens with `C` or `G`. The second identifies the workspace containing that channel and opens with `T`. Under `sources.model` or `sources.instructions`, they are the read-only strings `channel_id` and `workspace_id` of the `slack_grid_channel.slack` block.

```text
sources.model.slack_grid_channel.slack.channel_id
sources.model.slack_grid_channel.slack.workspace_id
```